A dependency-update bot has opened a pull request on a PHP weather-alert service, raising `anthropic-ai/sdk` from a 0.x release to 1.x. The service rewrites forecasts for farmers using a model older than Claude 4.7 on Amazon Bedrock, and the reviewer must decide whether to merge.

The pull request should be closed for now. Versions 1.0.0 and later of the Anthropic PHP SDK send API version `2026-10-21` with their requests, and Bedrock accepts that version only for Claude 4.7 and later. An app that calls an older model on Bedrock has to stay on the 0.x line:

```bash
composer require "anthropic-ai/sdk:^0.61"
```

The deciding combination is Bedrock plus a model older than Claude 4.7. If the service later moves to a Claude 4.7 or later model on Bedrock, `2026-10-21` is accepted and this reason for the pin no longer applies.